# Design note: which configuration keys a bootstrap server delivers, and which need consent

Claude Desktop on 3P (version 19.9903.0 or later) can receive its connection to Claude Models on Google Cloud (Anthropic managed) in the app, with MDM, from a bootstrap server, or from the Enterprise Admin Console. The provider is the Claude API, operated by Anthropic and billed through Google Cloud. This note plans a hand-written configuration served by a bootstrap server.

**Keys that every authentication method needs**

* `inferenceProvider`, set to `anthropicGoogleCloud`
* `inferenceAnthropicGoogleCloudProjectId`, the project's ID or number (the number when the ID contains a colon)
* `inferenceAnthropicGoogleCloudWorkspaceId`, the ID beginning with `wrkspc_`
* `inferenceCredentialKind`

**Keys tied to one method**

* In-app Google sign-in (Claude Desktop 19.28495.1 or later): `inferenceVertexOAuthClientId` and `inferenceVertexOAuthClientSecret`
* Credentials file: `inferenceVertexCredentialsFile`, the file's absolute path
* Helper script: `inferenceCredentialHelper`, the script's absolute path

All methods except the helper script also need `inferenceModels` with at least one full model ID.

**User consent**

With a bootstrap server, five of these values are keys that require user consent: the project ID, the workspace ID, the OAuth client ID, the credentials file path and the helper script path. The project and workspace IDs appear in every method, so any bootstrap rollout of this provider includes keys that require consent.

**If the credentials file method is chosen**

The configuration carries only a path. The Google credentials JSON file itself, such as a service account key, has to be placed at that same absolute path on each device. In the app, the method corresponds to **Cloud vendor profile** with **GCP credentials file path** filled in. A service account key is a long-lived secret, and whoever can read the file can act as that service account.